**Error: "spend limit increase request is already resolved"**

"spend limit increase request is already resolved" is a 400 error message from the approve endpoint of the Claude Enterprise Admin API, `POST /v1/organizations/spend_limit_increase_requests/{spend_limit_increase_request_id}/approve`. It appears when the member's request for a higher spend limit was already approved or already denied. Approval applies to pending requests, so calling approve a second time on the same `slir_` ID fails with this message instead of succeeding again. The API is in public beta and is available to Enterprise organizations with usage credits enabled.